**Which files does the `autoMode` block go in? I need one setup for me, one for the company, and one for our automation.**

Claude Code's auto mode classifier reads `autoMode` from three scopes, and they line up with your three cases:

- **One developer:** `~/.claude/settings.json`, for your personal trusted infrastructure.
- **Organization-wide:** managed settings, for trusted infrastructure distributed to all developers.
- **Automation:** inline JSON passed through the `--settings` flag or the Agent SDK, for per-invocation overrides.

Entries from these scopes are combined. Project settings are not on the list: the classifier doesn't read `autoMode` from `.claude/settings.json` or `.claude/settings.local.json`, so a block placed in either file has no effect on it.